A contract developer hired by a shoe retailer has forked Anthropic's commerce agent repository and settled on which of its sample builds to follow. She now wants to begin coding against her client's product catalog and is unsure where the tooling for that step lives.

It is in the repository itself. Anthropic's blueprint for commerce agents on Claude includes a Claude Code plugin, which is available in the repo. Its purpose is to take the blueprint and a chosen reference implementation and start building in Claude Code, and Anthropic describes it as the way to wire the blueprint to a company's own catalog. The order of work is to fork the repository, choose a reference implementation, and then use the plugin. Anthropic's Claude for commerce page sums up the flow this way: "Fork it, run it, and ask Claude Code to make it yours."